# Worked Example: Adding Message Behavior to the Anthropic SDK for TypeScript

Suppose a contributor to anthropic-sdk-typescript adds a behavior to `create`, along with a new helper class and a new rule for merging headers. The repository's CLAUDE.md shapes each step.

**Finding the copies.** The ways to create a message are copies of one another, so behavior added to `create` usually belongs on the streaming, parsing, and tool-runner entry points as well. Stable and beta are parallel copies too, in the generated types and in the hand-written helpers over them. The contributor therefore checks whether the twin of each changed piece needs the same edit. Both points are among the rules that the Claude SDKs share.

**Shaping the helper.** The helper takes the resource ID as its first argument, like a generated method, and its class is re-exported from the resource that creates it.

**Naming and typing.** An option that stays in JavaScript gets a camelCase name. A field sent to the API as-is keeps its snake_case wire name, as `max_tokens` does. If the helper tracks a state with several cases, one discriminated union represents it, not parallel maps. A list of allowed values lives in a single constant, and the type is derived with `(typeof X)[number]` so the two can't drift apart.

**Testing.** For streamed output, the tests reuse SDK internals such as `_iterSSEMessages`; a second SSE parser is not written. Cases differing only in input go into `test.each`, and large expected values become snapshots. The header merge rule needs a case in `tests/buildHeaders.test.ts` for each `HeadersLike` shape.